The advisor tool in the Claude API pairs an executor model with an advisor model, and not every pairing is allowed. With Claude Sonnet 5.5, the previous Sonnet and still served, the tool rejects three advisors: Claude Opus 4.8, Claude Opus 4.7 and Claude Sonnet 5. This restriction is among the five breaking changes that Sonnet 5.5 brings over Sonnet 5.